On his new laptop, a data analyst named Tobias sets up Claude Code with the same plugin his team uses. The plugin's automatic step worked on his old machine, but now each run leaves a failure notice containing this line:

```text
/bin/sh: node: command not found
```

The step is a plugin hook, a command that Claude Code runs when an event occurs, and the shell couldn't find the `node` program. There are two fixes. If Node.js isn't on the laptop, Tobias installs it. If it's installed already, he adds it to the `PATH` of the terminal he starts `claude` from. The terminal matters: the `PATH` to change is the one in the terminal that launches Claude Code.